**TypeScript, Managed Agents, self-hosted, one container per session. Minimal entrypoint?**

Construct an `EnvironmentWorker` (the SDK worker that runs a session's tools in your sandbox) and call `handleItem()`, which services a single work item that has already been claimed. Pass it an abort signal, and abort on SIGTERM or SIGINT. Here `client` is your SDK client and `controller` is an abort controller:

```typescript
process.once("SIGTERM", () => controller.abort());
process.once("SIGINT", () => controller.abort());

await new EnvironmentWorker({ client, workdir: "/workspace", signal: controller.signal }).handleItem();
```

`handleItem()` takes no arguments here because it reads the forwarded `ANTHROPIC_*` environment variables, including the per-session secret in `ANTHROPIC_WORK_SECRET`. The two handlers are your job: `EnvironmentWorker` installs none of its own, and aborting the signal is how a stopped container still uploads changed memory-store files.